**Correct way to test whether a Claude batch is done in Java? `==` or `equals`?**

`equals`. In the Java SDK for the Claude API, the Message Batches API represents a submitted batch as a `MessageBatch`, and its `processingStatus()` method returns a class, not a Java enum. The uppercase name `MessageBatch.ProcessingStatus.ENDED` invites the `==` habit that works for enum constants, but on class instances `==` compares references. Write the check this way:

```java
if (batch.processingStatus().equals(MessageBatch.ProcessingStatus.ENDED)) {
    System.out.println("Batch " + batch.id() + " has ended");
}
```

The same comparison, negated with `!`, is the condition for a polling loop that waits until the batch ends.